**Go developer here. I swapped a retiring model out of my agent. How do I get the scheduled deployment to pick that up?**

Update the deployment and pass the same agent ID again in `Agent`, the field's name in Go and C# (`agent` elsewhere). That moves the deployment to the agent's latest version. The step is needed because a Claude Managed Agents scheduled deployment (beta) runs one version of its agent and holds on to it even when the agent changes, so editing the agent alone leaves scheduled runs on the old version with the retiring model. If the deployment is paused, unpause it after the update, and the schedule resumes from the next scheduled occurrence.